**Q: What URL does the Ruby SDK actually hit when I use Claude through Microsoft Foundry, and can I point it somewhere else?**

`Anthropic::FoundryClient`, the Anthropic Ruby SDK's client for Claude in Microsoft Foundry, builds the address from the `resource` value you give it. Requests go to:

```
https://{resource}.services.ai.azure.com/anthropic/
```

With `resource: "example-resource"`, that becomes `https://example-resource.services.ai.azure.com/anthropic/`.

For a different endpoint, pass `base_url` when you create the client, or set the `ANTHROPIC_FOUNDRY_BASE_URL` environment variable. Either one is used instead of `resource`, so supply the base URL in place of the resource name and not in addition to it.